The CrowdStrike Falcon Foundry plugin for Claude automatically converts Swagger 2.0 API specs to OpenAPI 3.0. It performs the conversion through this tool:

```
npx swagger2openapi
```

Two conditions come with this step. Node.js is required, and the conversion makes a network call to the npm registry.